**Can we stop people from hooking their work Gmail or Slack up to a Claude account that isn't ours?**

*Someone mentioned that an employee could link their company Google Drive from a Claude account outside our enterprise. Is there a switch for that?*

There is. In centralized management, which is in beta on Enterprise plans, open the Domains page of the parent organization console at admin.claude.com, where company-wide settings are managed. Turn on **Restrict verified-domain connectors to your enterprise**.

With the setting on, Claude accounts outside your enterprise can't connect supported connectors using an email address on your verified domains. Google Drive, Gmail, Microsoft 365, and Slack are examples of supported connectors. A parent organization owner or admin has to change it, because child organization admins can't see or change parent-level settings.